**I count requests in a middleware and separately count API calls in my application code. Should those two numbers always match?**

They can differ. Anthropic SDK middleware, the hook that runs around requests and responses, fires on every attempt to send a request. When the SDK retries automatically, the new attempt goes through every registered middleware again.

Suppose one API call is sent, retried once, and then finishes. A logging middleware writes two entries, and a timing middleware records two measurements, one for each attempt. Your application sees just one result, which the SDK returns after the last attempt. The middleware counter therefore tracks attempts, while the counter in your own code tracks API calls, and retries account for the gap.